**Memory stores and the work secret in webhook-triggered Managed Agents workers**

*We're moving our self-hosted worker from `run()` to a webhook handler that claims items itself. We never passed a secret for memory stores before. Can we keep skipping it?*

No. A worker that polls with `run()` (`Run()` in Go) already holds the work item's per-session secret, which is why you never handled it. Once your code does the claiming, you must forward it, because `handle_item()` needs that secret to mount the session's memory stores.

| SDK | Method | Argument |
| --- | --- | --- |
| Python | `handle_item()` | `work_secret` |
| TypeScript | `handleItem()` | `workSecret` |
| Go | `HandleItem()` | `WorkSecret` |

In Python, where `work` is the claimed item, pass `work_secret=work.secret`. This applies to self-hosted workers for Claude Managed Agents, which are in beta.